**Design note: one model for language, another for embeddings**

The Claude Cookbook notebook "RouterQuery engine" (March 1, 2024) is a Python example of LlamaIndex's `RouterQueryEngine`, which routes a question to one of several query engines. It relies on two different models from two different providers, and its dependency list mirrors that split.

| pip package | Role | Import it enables in the notebook |
|---|---|---|
| `llama-index` | The LlamaIndex library | `from llama_index.core import Settings` |
| `llama-index-llms-anthropic` | Anthropic LLM integration | `from llama_index.llms.anthropic import Anthropic` |
| `llama-index-embeddings-huggingface` | HuggingFace embedding integration | `from llama_index.embeddings.huggingface import HuggingFaceEmbedding` |

Claude Opus 5.5 fills the language model role. It is selected by passing the model ID `claude-opus-5-5` to LlamaIndex's `Anthropic` class. The embedding role goes to `BAAI/bge-base-en-v1.5`, loaded through `HuggingFaceEmbedding`. The keyword differs between the two constructors: `model` for `Anthropic` and `model_name` for `HuggingFaceEmbedding`.

Both objects are then assigned to LlamaIndex's `Settings`, along with a chunk size of 512:

```python
from llama_index.core import Settings
from llama_index.embeddings.huggingface import HuggingFaceEmbedding
from llama_index.llms.anthropic import Anthropic

llm = Anthropic(model="claude-opus-5-5")
embed_model = HuggingFaceEmbedding(model_name="BAAI/bge-base-en-v1.5")

Settings.llm = llm
Settings.embed_model = embed_model
Settings.chunk_size = 512
```

These three assignments come before any index is built. Later calls in the notebook, such as `VectorStoreIndex.from_documents(documents)` and `LLMSingleSelector.from_defaults()`, are written without an `llm` or `embed_model` argument, so the `Settings` block is the one place where the notebook hands the two model objects to LlamaIndex.